**Q: Once the improvement merges, isn't the eval just scaffolding? I was planning to delete it after our `/claude-api hillclimb` run.**

Keep it, and preferably commit it. `/claude-api hillclimb` improves a Claude-powered app round by round against a fixed eval, and the harness change going into your PR is only half of what the run is worth. The other half is being able to re-baseline on the next model without rebuilding the eval.

If the eval and its flow directory aren't committed yet, there are three options: commit the eval, commit the eval plus its transcripts, or commit neither. Committing the eval is the recommended one. Take fresh file and size counts before choosing, because multiple rounds exist now.